**Action instances in the email-agent demo**

An action instance is a template filled in with precise parameters by the chat agent during a conversation and shown as a clickable button. In the email-agent demo (anthropics/claude-agent-sdk-demos repository, TypeScript), the Actions Specification (v2) expects the agent to make instances highly specific, with full context in both the `label` and the `description`. These two fields from a payment reminder instance show the intended level of detail:

```typescript
label: "Send payment reminder to ACME Corp for Invoice #2024-001",
description: "Invoice #2024-001 ($5,000) is 15 days past due",
```